**`EnvironmentWorker` handles path policy for memory stores**

`EnvironmentWorker`, an SDK helper (Python, TypeScript, Go) for self-hosted Claude Managed Agents environments in beta, updates two `AgentToolContext` options for each session's memory stores without any configuration from you:

- Each store's directory goes into `allowed_roots` (TypeScript: `allowedRoots`; Go: `AllowedRoots`), so the file tools can reach it.
- A store attached with `access: "read_only"` also has its directory placed in `read_only_roots` (TypeScript: `readOnlyRoots`; Go: `ReadOnlyRoots`), so `write` and `edit` refuse paths there.

These entries bind the file tools and do not constrain `bash`.